Which failures concern the log as a whole and not a single event? A developer at a hiking-trail guide asks this while labeling alerts for the Access Transparency check.

In `axt-verify`, Anthropic's verifier for the transparency log (beta), these failures involve the checkpoint, the signed statement that commits to every log entry so far. Each ends with exit status `1`:

- The origin is wrong.
- A valid signature is missing for any key built into the release; every built-in key must have one.
- The signed note is not well formed, for example a root hash that is not 32 bytes.
- The log shrank, or cannot prove that it extends the saved checkpoint. The output carries both checkpoints and the proof.
- Two signed checkpoints have the same tree size but different root hashes. The output carries both checkpoints.